# Operator briefing: known limits of the OpenShell self-hosted sandbox demo

This briefing covers the demo at `managed-agents/self-hosted-sandboxes/openshell` in anthropics/claude-quickstarts, which executes the tool calls of Claude Managed Agents sessions inside NVIDIA OpenShell sandboxes governed by `policy.yaml`.

**What normally happens when a session gets another message?**
The host script `on-work.sh` stops the sandbox when the worker exits. A later message creates a new work item, which restarts the same sandbox with a new token.

**When does another message fail?**
It fails after `on-work.sh` has exited non-zero. The session is still waiting on its tool call, and an event of this shape comes back with a 400:

```sh
ant beta:sessions:events send \
  --session-id "$session" \
  --event '{type: user.message, content: [{type: text, text: "Please try again."}]}'
```

**Will the poller try the work again?**
It will not. `ant beta:worker poll` stops the work item, and nothing retries it. A policy that OpenShell rejects is one trigger. An image the gateway cannot find is another, and so is having no gateway, the local service that creates sandboxes.

**How does an operator recover?**
The operator fixes the underlying cause and creates a new session.

**Can the demo move to Kubernetes or MicroVM sandboxes as it stands?**
Both OpenShell drivers need changes to the demo first. Each uses `/sandbox` as the working directory in place of the image's `WORKDIR`, and a cluster pulls the image from a registry. The demo has only been run on the Docker driver, where sandboxes are containers on the gateway's own host.